To ship sooner, a developer at a car-rental company proposes dropping the login step from the private fleet-scheduling server. His argument is that the link to claude.ai belongs to the company alone, so the link already decides who gets in.

Half of that is right. A Claude Enterprise MCP tunnel, which connects a private Model Context Protocol (MCP) server to claude.ai, serves only the organization that created it. The tunnel does not authenticate callers, though. That check belongs on the servers, so the recommended practice is to require OAuth authentication on every MCP server behind the tunnel, including this one.

He raises a second objection: the company's authorization server, the system that handles OAuth sign-in, is also reachable only internally. That case is supported, because OAuth sign-in can be set up through the tunnel when the authorization server is private.